**We ran a pile of test sessions while trying out async tools last week. Do those conversations clear out on their own?**

They stay until you remove them. A session in Claude Managed Agents is a stateful resource, and its transcript persists until you delete it. This holds for sessions created with async tools, the beta feature that lets the agent go on working and answering you while its tool calls run. A test session whose agent finished its task days ago still has its transcript, so cleaning up is a step that you take yourself.

On the retention terms, async tools in Claude Managed Agents are not eligible for zero data retention (ZDR). The one exception is self-hosted Managed Agents under Legacy ZDR.